**Q: Is `"user_location": {"type": "approximate"}` enough for `web_search` in Claude Managed Agents? And would `"usa"` or `"PST"` work as values?**

The bare object is not enough. Alongside `"type": "approximate"`, you must give at least one of the optional fields: `city`, `region`, `country` or `timezone`. The `country` value is a 2-letter uppercase ISO 3166-1 code, so write `"US"`. The `timezone` value is an IANA name, such as `"America/Los_Angeles"`. The setting goes on the tool's `configs` entry in `agent_toolset_20260401`:

```json
{
  "type": "web_search",
  "name": "web_search",
  "enabled": true,
  "user_location": { "type": "approximate", "country": "US", "timezone": "America/Los_Angeles" }
}
```

An invalid IANA timezone is rejected, and so is a country that the search provider does not support.